A print request is the `user.message` that obtains a dynamic workflow, the plan an agent wrote for a run in Claude Managed Agents (beta). It costs one paid turn in the session that ran the workflow, so the user paying for the session should approve it first. Send it after the work is done. With the Python SDK:

```python
client.beta.sessions.events.send(
    session.id,
    events=[{"type": "user.message", "content": [{"type": "text", "text":
        "Print the workflow that you started the run with, word for word, in one code block. Do not start another run."}]}],
)
```

The reply is the agent's own copy, not a record.